**Am I right that the Polywhaler plugin has separate tools for Smart Money and for the Bitcoin forecast, three apiece?**

Yes, the Polywhaler plugin for Claude lists three of each. The Smart Money tools are `get_smart_money_flow`, `list_smart_money_leaderboard` and `list_smart_money_trades`. Smart Money is Polywhaler's data on wallets ranked by Smart Money Score, what they are buying, and net whale (large trade) flow by category.

The Bitcoin forecast tools are `get_btc_forecast`, `list_btc_forecast_history` and `list_btc_forecast_markets`. Polywhaler's forecast is hourly, is fitted to Polymarket and Kalshi price markets, and comes with its source markets and history. All six tools are read only. Polywhaler says Smart Money scores are algorithmic estimates, not findings about any person and not financial advice.